Tomasz supervises a support desk and works closely with the product team. He wants Claude to open a record when a customer reports a problem, and also to go through the product improvements being tracked in DevRev. He checks what the DevRev plugin for Claude offers for each job.

The plugin has three tools for tickets and three for enhancements, but the two sets differ. For tickets, it provides `create_ticket`, `update_ticket` and `get_ticket`. For enhancements, it provides `get_enhancement`, `update_enhancement` and `list_enhancements`.

Both record types can therefore be fetched and updated. Creating appears only in the ticket set, and listing appears only in the enhancement set. Tomasz can have a new ticket opened through `create_ticket` and have enhancements listed through `list_enhancements`. The plugin's tool list includes no tool named for creating an enhancement and none named for listing tickets.